**Worked example: brand discovery with only Notion connected**

Suppose a marketer uses Tribe AI's Brand Voice plugin in Claude Cowork and has connected Notion and nothing else. She runs the discovery command, which searches connected platforms for brand materials:

```
/brand-voice:discover-brand
```

The command accepts an optional argument, hinted as "[company name or platforms to search]". Had she added her company's name, it would have been used for targeted searches, and naming platforms would have confined the search to them.

Claude's first task under the command is a 2-3 sentence orientation. It should tell her that her connected platforms will be searched, that a discovery report will follow, and that brand guidelines can optionally be generated and written to `.claude/brand-voice-guidelines.md` in her working folder, with nothing saved until she explicitly approves.

Platform validation comes early in the workflow. Notion is a document platform, so the condition that halts discovery does not apply. Her setup does meet the conditions for two warnings:

1. She has none of the primary file storage platforms, which are Google Drive, Microsoft 365 and Box. Brand documents frequently live on those, so Claude is told to warn that discovery will proceed but its results may have significant gaps.
2. She has a single platform. Claude is told to warn that discovery works best with 2+ platforms, which allows cross-source validation, and that single-platform results will have lower confidence scores.

Connecting Google Drive alongside Notion would remove both conditions, since it is primary file storage and a second platform.